**Custom retry code or automatic fallback?**

Two apps at a garden-supply company call the Claude Messages API. The planting-calendar widget just needs some answer when a model refuses. The landscape-design advisor is pickier: it caches a long plant catalog, decides for itself when to try a second model, and shouldn't restart a half-written plan.

The widget needs no custom logic, so server-side fallback or client-side fallback fits. Each one applies fallback credit, the discount that avoids paying to cache a conversation twice, without extra code.

The advisor matches all three reasons for redeeming the credit by hand: its own retry after refusals, long cached content, and a second model continuing an answer. It sends the `fallback-credit-2026-07-01` beta on both requests, reads the token from `stop_details`, and passes it as `fallback_credit_token` to a permitted fallback model within 5 minutes. Fallback credit is in beta.